**What Claude sees after logging a customer's name**

Take the insurer's repo in Claude Academy's example: Claude Code edits `claims-api/routes/status.py`, and line 10 now logs the field `policy_holder_name`. The edit stays in place, since the hook runs afterward, but Claude receives the location and the field along with the rule that was violated. That rule is number 4 of the `secure-api-review` skill, which bars fields tagged pii from logs and error messages.

```text
secure-api-review rule 4: a pii field reaches a log or an error message.
claims-api/routes/status.py:10: policy_holder_name
```